**I'm sketching out a small client for the Claude API and want to cover skill versions properly. What operations are there, and how do the URLs line up?**

The Claude API has four skill version endpoints, spread over two paths:

```
POST   /v1/skills/{skill_id}/versions
GET    /v1/skills/{skill_id}/versions
GET    /v1/skills/{skill_id}/versions/{version}
DELETE /v1/skills/{skill_id}/versions/{version}
```

In that order, they are Create Skill Version, List Skill Versions, Get Skill Version and Delete Skill Version. The shorter path needs only `skill_id`, the parameter that identifies the skill, and it handles creating a version (POST) and listing versions (GET). The longer path adds `version`, which identifies a single version, and it handles getting (GET) and deleting (DELETE) that version. GET appears on both paths, so the `{version}` segment is what separates listing from getting.